**`rmcp` and output validation**

`rmcp`, the Rust SDK for the Model Context Protocol (MCP), does not validate tool results against the `outputSchema` (the schema for structured results) that a tool declares. The tutorial client `mcp-client-rust`, which uses `rmcp` 3.4, fills that gap itself with the `jsonschema` crate 0.59. It compiles one `jsonschema::Validator` per tool that has a schema, stores it by tool name, and checks every successful result against it.

```rust
/// Compiled `outputSchema` per tool name. rmcp does not validate results,
/// so this client does it with the `jsonschema` crate.
output_schemas: HashMap<String, Validator>,
```